About one to two minutes is the usual wait for a security result after a third-party skill or plugin is uploaded or edited in a Claude Enterprise organization, and the work takes place in the background. A repeat upload of an identical skill comes back nearly at once, since the earlier result was cached. Both timings describe skill and plugin scanning, the feature that looks for malicious content in these files.